`BetaManagedAgentsBashToolConfigParams` describes an override for the `bash` tool in Anthropic's typed SDKs for Claude Managed Agents. It is one of eight sibling types, one per built-in tool of `agent_toolset_20260401`; `BetaManagedAgentsWebFetchToolConfigParams` and `BetaManagedAgentsWebSearchToolConfigParams` are two of the others. Together they form a union, and every entry in the toolset's `configs` array is a member of it. The `type` field is the discriminator that tells the members apart.